**Modeling `SessionThread` in my database. Which fields, which statuses, and what can be null?**

A `SessionThread` in Claude Managed Agents (beta) describes one agent's thread within a session. It carries `id`, `status`, `agent`, `parent_thread_id`, `workflow_run_id`, `archived_at`, and optional `stats` and `usage`. The `status` value is one of `running`, `idle`, `rescheduling` or `terminated`.

Two nulls carry meaning. `parent_thread_id` is null for the primary thread (the session-level stream with the coordinator's trace), and that thread is included when you list a session's threads. `workflow_run_id` is null on every thread except those belonging to a dynamic workflow run, so it tells you which threads a run created. Since `stats` and `usage` are optional, your schema should allow them to be absent.